A newsletter writer puts together a weekly markets roundup. One issue may touch on share prices, funds, digital coins, currency moves, raw materials, a company filing and the state of the economy. He wonders whether a single addition to Claude can reach across all of those subjects.

The FMP plugin in the Claude marketplace has that breadth. Its listing says the financial data covers stocks, ETFs (exchange-traded funds), crypto, forex (foreign exchange), commodities, SEC filings, economic indicators and more. Several of its tool names line up with his topics: `etfAndMutualFunds`, `crypto`, `forex`, `commodity`, `secFilings` and `economics`. The data is both real-time and historical.

He can add FMP by choosing "Add to Claude" on its page at https://claude.com/marketplace/plugins/fmp.